**Annotated log: four failed fallback credit retries in one afternoon**

These lines come from an application that uses fallback credit (beta on the Claude API, header `fallback-credit-2026-07-01`). After a refusal, the application retries on another model and attaches the credit token that the refusal returned.

```text
13:02  400  fallback_credit_token: does not belong to this workspace
13:47  400  fallback_credit_token: invalid or malformed
14:30  400  fallback_credit_token: cannot be redeemed from a sandbox with restricted network access; retry without it
15:11  529  fallback_credit_token: redemption temporarily unavailable
```

**13:02.** The refusal happened in the production workspace, but the retry left from staging. The fix is to send it from the workspace that received the refusal.

**13:47.** A string helper clipped the end of the token. The API returns this error whenever the token has been altered or cut short. The application can resend the token exactly as it arrived, or it can retry with none.

**14:30.** This retry was issued by code running inside a sandbox with limited networking. The token can't be redeemed from there, so the retry goes out again without it.

**15:11.** The last line differs in kind. The first three are `invalid_request_error` responses, while this one is a 529 `overloaded_error`, the only token error with that status. It says that the API can't check the token right now. Leave the request and the token unchanged and send them again within the token's 5 minutes. The SDK retries this status by itself.